Finding every high-priority issue labeled urgent in Canopy means typing a query into the advanced filter:

```
priority = High AND labels = "urgent"
```

A query like this can be saved under a name and reopened later from the sidebar or a dropdown. For quicker lookups, the Backlog offers a quick filter, and pressing Cmd+K brings up a global search where part of an issue's summary is enough to find it. These behaviors are required by "Search and Filter Functionality", a test scenario in `prompts/canopy/BUILD_PLAN.md` from the archived anthropics/riv2025-long-horizon-coding-agent-demo repository.